The claude-tag-troubleshoot plugin is licensed under Apache 2.0, as the License heading of its README states. It is a Claude Code plugin in Anthropic's GitHub repository anthropics/claude-tag-plugins that helps users set up and debug @Claude, and it includes the `config-guide` and `debug-plugins` skills along with the `/claude-tag-troubleshoot:debug-plugins` command.